**How long does each step of the Code Modernization plugin take? I need to know whether to block out a morning or a week.**

The README of Code Modernization (`code-modernization` in the `claude-plugins-official` marketplace for Claude Code) gives rough figures for systems of tens of thousands of lines. Preflight takes 3 to 4 minutes, assess 5 to 8, map 5 to 15, extract-rules 5 to 15, and brief, which writes the plan, about 5. Building is slower: one module takes 15 to 30 minutes, and an uplift pilot, the first small unit moved to a newer version of the same technology, takes about 15 minutes. These are approximate times that apply to codebases of that size.